Deciding whether a Claude Managed Agents session needs a spending ceiling has to happen before the session exists. In the Managed Agents beta, there is no way to add a ceiling to a session that began without one. The rule is looser for a session that started with a cap: that cap may later be adjusted or taken off. A developer who expects to want a limit therefore includes the `budget` object in the request that creates the session.